`inferenceModels` decides whether third-party (3P) Claude Desktop deployments on Amazon Bedrock keep `global.` model IDs. In v18.19841.1 (2026-12-01), deployments that use an API key or credential helper and have no `inferenceModels` changed: new sessions with no saved model began to start on a geographic profile, such as `eu.`, where AWS lists one. AWS charges more for a geographic profile and puts it under a separate quota. Listing `global.` IDs in `inferenceModels` keeps `global.`.